Nine tools are available to an AI assistant that works with OpenText delivery products through their official Model Context Protocol (MCP) server. Six carry a `get_` prefix: `get_entities`, `get_entity`, `get_entity_field_metadata`, `get_entity_labels`, `get_entity_type_metadata`, and `get_entity_types`. The remaining three are `add_comment`, `create_entity`, and `update_entity`. This set belongs to the plugin that the Claude marketplace lists as OpenText SDP, whose stated purpose is to search, create, and update work items and delivery data.